**Q: After I send a request with caching enabled, can I see how much of my prompt got saved to the cache?**

You can. Every Claude API response you inspect has usage stats, and the field to look for is `cache_creation_input_tokens`. It reports how many tokens were written to the prompt cache, the store of context that later calls can reuse. With the Anthropic Python SDK, read it from the object returned by `client.messages.create`:

```python
print(response.usage.cache_creation_input_tokens)
```

Look at it on the first call that includes `cache_control`, since that call creates the cache entry. In the Claude Cookbook tutorial from August 14, 2024, which cached Pride and Prejudice with `claude-sonnet-4-5`, the field showed 187,347 tokens on that first call.